# Briefing for teams operating Zoom Video SDK BYOS

**Subject.** The Zoom plugin for Claude, found in the partner-built folder of the anthropics/knowledge-work-plugins repository on GitHub, includes a use-case guide on BYOS (Bring Your Own Storage). This Zoom Video SDK feature delivers cloud recordings directly to a customer-owned Amazon S3 bucket, so the customer downloads nothing. Zoom performs the upload of files such as .mp4, .m4a and .txt through an IAM role or an access key.

**Finding files.** Recordings are written to `Buckets/{bucketName}/cmr/byos/{YYYY}/{MM}/{DD}/{GUID}/cmr_byos/`.

**Automating storage locations.** The Video SDK BYOS Storage APIs provide four calls. `GET /v2/videosdk/byos/storage` returns the list of locations, and `POST /v2/videosdk/byos/storage` adds a new one. For an existing location, `PATCH /v2/videosdk/byos/storage/{storageId}` updates it and `DELETE /v2/videosdk/byos/storage/{storageId}` removes it.

**Main caution.** Zoom's web portal handles only a recording's metadata and never the files in S3. A deletion made in the portal therefore removes metadata alone. That metadata can be restored from the trash for 30 days, which brings playback back. Once 30 days have passed it is permanently deleted and portal playback is lost, even though the files are still in the bucket.

**Recommended practice.** For full control over BYOS recordings, the plugin's guide advises using APIs rather than relying on the portal.